Claude for Manufacturing's customer-inquiry-intake skill addresses the request for quotation (RFQ) that arrives as a forwarded email thread, giving the example of a requirement found in the fourth message down. It instructs Claude to read the thread and to cite the message that each extracted field came from. It also warns against treating the latest message as the requirement just because it is the latest.